**Listing models with beta headers in TypeScript on API version 2026-10-21**

When TypeScript code needs a list of Claude models and must include beta headers in that request, the SDK for API version `2026-10-21` expects the beta namespace:

```typescript
const page = await client.beta.models.list({ betas: [beta] });
```

Handing the same object to `client.models.list` no longer matches its types. The `betas` property was removed from both non-beta parameter types, namely `Anthropic.ModelRetrieveParams` and `Anthropic.ModelListParams`.